Escalation questions that suit an in-house department differ from those that suit a solo lawyer, so the Commercial Counsel plugin establishes the setting before it reaches Part 3 (escalation) of its setup interview. Five answers are offered: solo/small firm (no hierarchy); midsize/large firm; in-house; government/legal aid/clinic; or a practice that fits none of them. The question is asked a single time, and the result goes into the team's practice profile under `## Who we are` as a `**Practice setting:**` line. The instruction belongs to the `cold-start-interview` skill of `commercial-legal` in Anthropic's repository anthropics/claude-for-legal.